The growth-pulse output template in Anthropic's Small Business plugin places two prohibitions on how Claude deals with failed or absent data. It reads: "Never surface a connector error mid-brief, and never let a missing source silently remove a section without a word." A connector here is a link to one of the business's tools, such as HubSpot, and the brief is the one-page growth pulse report.